`getSDKVersion()`, `exportLog()` and `cleanAllExportedLogs()` are the three utility methods of `IZoomVideoSDK`, the main interface of the Zoom Video SDK for Windows. None of them takes an argument. The first two share the return type `const zchar_t*`, and the third returns `ZoomVideoSDKErrors`. The Zoom plugin's Windows API reference in anthropics/knowledge-work-plugins groups them together under a "Utilities" comment.

```cpp
// Utilities
virtual const zchar_t* getSDKVersion() = 0;
virtual const zchar_t* exportLog() = 0;
virtual ZoomVideoSDKErrors cleanAllExportedLogs() = 0;
```